Overriding one option for a Model Context Protocol (MCP) tool leaves that tool's other option inherited. In a Claude Messages API request using the beta MCP connector, the toolset below disables `search_events`, yet the tool still carries `defer_loading: true` because its entry doesn't set that field. The remaining tools stay enabled and also have `defer_loading: true`.

```json
{
  "type": "mcp_toolset",
  "mcp_server_name": "google-calendar-mcp",
  "default_config": {"defer_loading": true},
  "configs": {"search_events": {"enabled": false}}
}
```

This field-by-field result comes from the `mcp_toolset` merging order: a value in `configs` wins over one in `default_config`, which wins over the system default.